**I installed a Claude Code plugin that's supposed to include agents. Do I have to register or import them somewhere first?**

No registration step is needed. Subagents that ship inside a plugin, called plugin subagents, load automatically once the plugin is installed, and they sit alongside any custom subagents that you wrote yourself.

To find them, look in the @-mention typeahead. Plugin subagents are listed there under their scoped name, which puts the plugin's name in front of the agent's name, as in `my-plugin:reviewer`. A subfolder inside the plugin's `agents/` directory becomes part of that identifier too: the file `agents/review/security.md` in the plugin `my-plugin` registers as `my-plugin:review:security`. They are available wherever the plugin is enabled.